Noor, a technical writer, added a plugin while browsing on claude.ai. Now she wants it in Claude Code and assumes she must find the matching catalog and register it there by hand.

What she browsed was Anthropic's directory, the plugin catalog on claude.ai. The directory is separate from Anthropic's Claude Code marketplaces, such as `claude-plugins-official`, which are catalogs defined in repositories. A plugin added from the directory reaches Claude Code through account sync instead.

Noor signs in to Claude Code with her claude.ai account, so she starts Claude Code again, and it downloads the plugin in the background. To check, she runs `claude plugin list` in her shell and looks for `<plugin>@synced` under `Synced from claude.ai`.